Claude for Manufacturing's prior-model procedure (`adapt-prior-model.md`) names the new document according to which skill called it. For `design-space-explore`, the name is the variant's ID, traceable to its parameter set as described in `variant-generation.md`. For `rfq-to-quote` path B, which adapts a prior part's model for a quote line, the name follows the same pattern as a model built from a drawing:

```
<inquiry>_L<line>_<part>_R<rev>
```

Where the engineer asked for one, `design-space-explore` may use a clearly named configuration of the base model instead. Path B has no such option and always uses a new document.